The break-even point in Claude prompt caching is the number of requests at which caching costs less than sending the prefix uncached. On a model whose cache reads cost about 0.1× base input, the 5-minute TTL (entry lifetime) gets there at two requests: 1.25× + 0.1× = 1.35×, against 2× uncached. The 1-hour TTL needs at least three: 2× + 0.2× = 2.2×, against 3×. Read prices differ by model, and cheaper reads, such as 0.05× on Claude Opus 5.6, move these figures proportionally.